**All our Claude requests go through Google Cloud's Agent Platform. Why am I being told we need a Claude Console organization for EFS storage settings?**

The keys and buckets for Enterprise Frontier Safeguards (EFS) aren't configured on Agent Platform. You set them with the data controls API, which is in beta, and you call that API on the Claude API. EFS itself is in beta too. There are three requirements:

- a Claude Console organization that isn't managed through a cloud provider;
- proof that you own each project that sends requests or holds a key or bucket;
- Anthropic's approval to set keys and buckets.

The setup guide from your Anthropic account team explains how to meet each one.